Only one model in the current Claude lineup shares the `high` default effort that the legacy Claude Opus 4.8 has on the Claude API. Effort is the parameter that steers adaptive thinking, which this current model keeps always on. It offers a context window of 1M tokens and a max output of 128K tokens, and it is the lineup's most expensive at $8 input and $40 output per million tokens. The model is Claude Fable 5.2.